Picking migration steps for a Claude Enterprise MCP tunnel starts with knowing what the install runs, since the wrong steps can cut the tunnel off. The tunnel's page in **Organization settings > Tunnels** shows the starting point, and artifact names give a second clue. If the deployment came from the research preview's Helm chart, which is version 2, its proxy runs from an image called `mcp-proxy`, and the chart itself carries the name `mcp-tunnel`.